**I inherited a system that I don't know well, and I'd like to see where its design is risky. Does the Opsera DevSecOps plugin for Claude have something for that?**

It does. Run this command from the Opsera DevSecOps plugin:

```
/architecture-analyze
```

The command performs a risk-focused review of your system design. According to the plugin's listing in the Claude plugin marketplace, architecture analysis examines auth routes and failure modes (the ways in which the system can break), and it generates quantified architecture diagrams. Architecture analysis is one of the plugin's four core tools, each of which the listing says returns findings with severity ratings and remediation steps.